# Troubleshooting the `Input` field in a Claude Code mod

`Input` is the text field that a Claude Code mod returns from its `ui.render` hook, the function that decides what a pane shows. The entries below refer to these JavaScript props, which the terminal draws as `Note: Type a note and press Enter ⏎ add`:

```javascript
Input({
  key: 'new-note',
  label: 'Note',
  placeholder: 'Type a note and press Enter',
  value: '',
  submitLabel: 'add',
})
```

### The user's half-typed text gets replaced

Check whether your hook computes a new `value` on each run. During a redraw, the field holds on to what the user typed only while `value` is the same as before. A changed `value` overwrites their text. Pass a constant, such as `''`, if you want their typing left alone.

### I want to put my own text in the field, but nothing changes

This is the same rule from the other side. Redrawing with an identical `value` preserves the user's text. Supply a different `value` to substitute yours.

### The placeholder never appears

The dim `placeholder` shows only while the field is empty. If `value` sets starting text, the field isn't empty, and the placeholder stays hidden.

### The label has two colons

The terminal draws `: ` after `label` for you. Write `'Note'`, not `'Note:'`.

### The hint after `⏎` describes the wrong action

That word comes from `submitLabel`. Set it to whatever Enter does in your field, such as `add`.

### Pressing Enter doesn't send anything to Claude

That is the expected behavior. Enter calls your `onSubmit(value)` callback with the field's text, and no turn begins unless that callback calls `$.prompt.submit`.